Planning an agent that works in Korean and Arabic raises the question of where to run it. Seven platforms carry Claude's multilingual support (its ability to work in many languages) through the Messages API, yet only three of them list a second API for it. Those three are Claude Models on Google Cloud (Anthropic managed), Claude Platform on AWS, and the Claude API. On each one, the second API is Managed Agents, with the status Available and coverage of all Claude models.